The Claude mobile app and the browser extension are examples of non-web surfaces, meaning ways of reaching Claude other than the web interface. For consumer products such as Claude Free, Pro and Max, Claude's access to location data on these surfaces is managed at the device level. Anthropic's mandatory country/region-level inference for security and anti-abuse is a separate use that cannot be toggled off.